Oksana's data pipeline converts every setting ending in `_enabled` to true or false. An older record about how much Claude thinks before answering came through as "true", although its raw value was the word "off".

That record is a `thinking_mode_enabled` entry in the `updates` array of a `claude_user_settings_updated` activity, from the Compliance API feed at `GET /v1/compliance/activities`. It reports a change to the thinking mode setting, and its values aren't booleans. The optional `current_value` and `previous_value` are each `"adaptive"`, `"extended"`, `"off"`, `"unspecified"` or null.

```json
{
  "type": "thinking_mode_enabled",
  "previous_value": "extended",
  "current_value": "off"
}
```

She should store these as strings and exempt the type from her boolean cast. Thinking mode isn't among the settings whose changes are listed as recorded, though older events may include other settings such as this one.